After a week on a billing report feature, Ingrid has a branch with many commits, and the last one only fixes some whitespace. She worries that an automatically written pull request description would talk about whitespace and miss the real work.

The `/commit-push-pr` command in Anthropic's Commit Commands Plugin for Claude Code, which commits, pushes and opens a pull request in one step, avoids that problem. It analyzes all commits in the branch, not just the latest, so the description draws on the full branch history.

The PR description it writes contains three things:

- a summary of changes in 1-3 bullet points,
- a test plan checklist,
- Claude Code attribution.

Her reviewers therefore get a short account of the whole week's work and a checklist for testing it. The plugin's README advises reviewing the PR description and editing it if needed.